Nadia, an Admin at a publishing house, is about to ask the editorial team about their use of Claude. Her last company poll drew a handful of replies, so she wants some idea of the turnout before she commits to a launch.

The estimated reach panel in Claude's surveys feature gives her that forecast. It appears with the preview while she creates a survey at Analytics > Surveys, just before she schedules it or saves a draft. The panel reports three figures: how many users are in the audience she selected, how many of them are active in Cowork or chat, and the expected number of responses. If the expected count looks thin, she can select additional groups or all members.

Surveys are in beta for Claude Enterprise plans; organizations using customer-managed encryption keys (CMEK) can't use them during the beta.